# Help desk log: four tickets about getting a customer-managed key for Claude

A customer-managed key (CMEK) lets an organization hold, in its own key management service, the key that Anthropic uses to encrypt its data. These tickets concern access and permissions.

**Ticket 1: "We don't use Enterprise Frontier Safeguards. Are we locked out?"**
No. Enterprise Frontier Safeguards (EFS), which is in beta, is one path, and organizations on it get CMEK access as part of EFS setup on Claude Platform. Without EFS, contact your Anthropic account team or apply for Enterprise Data Controls.

**Ticket 2: "Our organization has access. Can any developer attach the key?"**
Two conditions must both hold. The organization needs CMEK access through EFS or Enterprise Data Controls, and the person attaching the key in the Claude Console must be an Organization Admin. Pass the request to someone with that role.

**Ticket 3: "We run Claude Models on Google Cloud (Anthropic managed) and have no bucket."**
You can use a key there without one. The required role is `roles/claude.admin` in place of Organization Admin. Start in the Google Cloud console, open the Claude Console from it, and follow the steps for your own key when adding cloud resources. A sister team on Claude Platform on AWS shouldn't copy this, since that platform has a separate CMEK procedure.

**Ticket 4: "Access is approved. Anything to tell the workspace owner first?"**
Tell them what the attachment changes, because it is permanent. Some features turn off. Access Transparency can turn on for that workspace, with no way to turn it off later. On Claude Platform, the workspace also loses the option of switching to **Legacy ZDR**.